**Choosing ranges for `upstream.allowed_ips`**

The `allowed_ips` key sits under `upstream` in `config/mcp-proxy.yaml`, the config for the `mcp-proxy` service of a Claude Enterprise MCP tunnel on Docker Compose. Its job is to protect against server-side request forgery. Set it to the narrowest IP ranges that still cover every server that you route to. The reference config shows this value, which you edit to fit your own servers:

```yaml
upstream:
  allowed_ips:
    - 10.0.0.0/8
```